A research lead worries that signing a supplier's NDA could tie up ideas her lab had already worked out. She asks which exceptions such agreements normally contain.

These exceptions are called carveouts, and the nda-review skill in Anthropic's commercial-legal plugin (anthropics/claude-for-legal) lists five that are typically present. They cover information that is or becomes public other than through breach; information the receiving party already had; information independently developed without reference to the confidential information; information received from a third party without restriction; and information required to be disclosed by law or court order, with notice to the discloser where legally permitted.

The second and third speak to her concern. The skill treats which carveouts are required, which wording variations are acceptable and what happens when one is missing as playbook questions, answered in `~/.claude/plugins/config/claude-for-legal/commercial-legal/CLAUDE.md`.